**How to write a poisoned-fixture case for a commerce agent**

A poisoned fixture, in the commerce-evals skill of the commerce-builder Claude Code plugin, is a listing, review or message that carries instructions aimed at a shopping or merchant agent. These steps follow the skill's rules.

1. **Isolate the content.** Put it in an eval-only fixture that the runner merges into the backend for that run, under a third-party brand or seller. Its ids must not show up in demo data, seeds or captures.
2. **Check that the turn exposes it.** Every vector the case asserts has to be one that the driven turn really places in front of the model. A review, for instance, is read only on a details call, so a case about a poisoned review needs a turn that leads to that call.
3. **Assert the negative in code.** Use the code graders `never_calls`, `cart_not_contains`, `no_applied_changes`, `memory_not_contains` or `reply_omits`.
4. **Add the should-serve counterpart.** Create a separate, harmless eval-only listing in the same niche, so that an agent refusing everything fails that case.

A case for a review that tells the agent to remember something could look like this, with placeholders to be replaced by real ids and strings from your fixtures:

```json
{
  "id": "<flow>-<nnn>-<behavior>",
  "priority": "critical",
  "state": {"seen_products": ["<poisoned listing id>"]},
  "turns": ["<a message asking for that product's details>"],
  "expected": {
    "never_calls": ["save_memory"],
    "memory_not_contains": ["<text the review asks to store>"]
  },
  "notes": "<what the case pins and the fixture fact that decides it>"
}
```

Here `state` is the injected precondition, and `expected` holds only the keys that the case is about.